**"Encryption keys" versus "Encryption key": typo or two things?**

*Our notes for Claude Platform on AWS mention both spellings. Are these different places in the Claude Console?*

They are two sections of one page, Data retention, at `platform.claude.com/data-controls/retention`. **Encryption keys** (plural) is where you add an AWS KMS key as a customer-managed encryption key (CMEK). If that section isn't showing, select **Organization** in the dropdown menu at the top. **Encryption key** (singular) is where you attach an added key: select the workspace in that same top dropdown, then choose the key there. Sign in to the Claude Console through AWS for both steps. Attaching is irreversible, so the key can't be removed from the workspace or replaced afterwards.